Some tools that receive uploads from Claude must not execute twice for the same upload. For such a tool, the MCP server has two cases to handle, both on the upload's second call, which is where the tool runs. Identical copies sent at once lead to a single run, and the extra copy receives `isError: true` or `-32602`. A later replay of a call that succeeded receives `-32602`. Both cases belong in curl testing of a connector that uses the experimental `io.modelcontextprotocol/files` extension.